"Invalid plan." That is all the checking script says when a moving company's paperwork tool rejects the values Claude proposes for a delivery order PDF. The message gives Claude nothing to act on.

In an Agent Skill, a `SKILL.md` file bundled with scripts, a validation script often checks Claude's plan file before changes are applied. Such scripts should be verbose, with specific error messages that help Claude fix the issue. A good one names the missing field and lists the valid ones:

```
Field 'signature_date' not found. Available fields: customer_name, order_total, signature_date_signed
```

This output identifies the faulty entry, `signature_date`, and puts the real field name, `signature_date_signed`, beside it. The developer rewrites each failure in the script along these lines, so Claude has what it needs to correct the plan and validate again.